A Slack channel can become set up for Claude Tag in three ways: through claude.ai, through Claude's first use in it, or through an earlier API request. In each case, asking the beta Claude Tag API to set it up again gives back the channel that already exists. That is why `POST /v1/organizations/claude_tag/slack_channels`, the Set Up Slack Channel endpoint, is repeatable.